# Decision guide: inline data, the Files API, or the Files API with code execution

An application built on the Anthropic API can give Claude a file in several ways, and the right one depends on what Claude must do with it.

**Does Claude only need to look at an image or PDF?** The file can be encoded as base64 data directly in the message. The Files API offers a different path, in which the file is uploaded in advance and referred to later by its file ID.

**Will the file come up again, or is it large?** Choose the Files API. It is particularly useful when one file is referenced several times, or when its size makes including it in each request unwieldy.

**Does the job require running code?** Add the code execution tool. Because it is server-based, there is nothing to implement: the request includes a predefined tool schema, and Claude may then execute Python in an isolated Docker container. The container cannot reach the network, so a task that depends on calling an external API from inside the code does not fit.

**Does the code need to read or produce files?** Use both features together. Data analysis is the natural case, and the pairing also suits these tasks:

- processing and manipulating images
- parsing documents and transforming them
- mathematical computation and modeling
- generating reports with custom formatting

With the combination, a developer hands a complex computational task to Claude, which runs a solution and iterates on it. Control over inputs and outputs stays with the developer, since both pass through the Files API.